**Q: I heard Claude for Manufacturing can create things in Fusion but won't edit my existing documents. True?**

That's accurate. The plugin's write guard, the rule that skills do not write to systems such as Fusion except through a path a `custom-connector` engagement explicitly granted, has one narrow exception for Fusion. The `design-space-explore` skill and the design step of `rfq-to-quote` create new documents, namely variants and an estimating model, and they never modify an existing one. The plugin's `approval-gates.md` file says this exception is not a write to a record.